**Q: I had a project idea last week and I love it. What would the Bio-Research plugin's problem-selection skill say about running with it right away?**

It would flag the trap called "Jumping on the First Idea." The scientific-problem-selection skill in Anthropic's Bio-Research plugin warns against treating ideas with reverence instead of skepticism, because confirmation bias sets in quickly. Its advice is to treat new ideas like leeches trying to steal your time and to "Look for the warts." Rather than committing to one candidate, you should develop several ideas in parallel and comparison shop among them. The self-check is whether you have critically evaluated at least 3-5 alternative approaches.